**Five settings for a Python workload federated through Okta**

Before a Python program can trade an Okta token for Claude API access, it needs to know the Okta issuer URL and four Anthropic IDs: federation rule, organization, service account and workspace. The Workload Identity Federation example for the Anthropic Python SDK keeps all five in the environment. Only the workspace is looked up with `.get()`:

```python
workspace_id=os.environ.get("ANTHROPIC_WORKSPACE_ID"),
```

Bracket lookups such as `os.environ["ANTHROPIC_ORGANIZATION_ID"]` read the rest. Those four variables are `OKTA_ISSUER`, `ANTHROPIC_FEDERATION_RULE_ID`, `ANTHROPIC_ORGANIZATION_ID` and `ANTHROPIC_SERVICE_ACCOUNT_ID`.